**A note to a colleague on running one session at a different effort level**

You asked how to run tonight's hard refactoring job at a specific effort level without touching the shared agent in Claude Managed Agents. Create the session with `agent_with_overrides`, the form of the `agent` parameter that changes configuration for one session, and put `effort` inside the override's `model` object. In the Python SDK:

```python
session = client.beta.sessions.create(
    agent={
        "type": "agent_with_overrides",
        "id": agent.id,
        "model": {
            "id": "claude-opus-5-6",
            "effort": effort_level,
            "inference_geo": geo,
        },
    },
    environment_id=environment_id,
)
```

Here `effort_level` and `geo` are variables holding the values you want. Pick a level that the model supports, because an unsupported one fails the request with a 400 error.

I included `inference_geo` even though you only asked about effort. A `model` override replaces the agent's whole `model` object, so whatever you leave out is lost for that session. Our agent pins an inference geo. If your override omitted it, the pin would be cleared and the session would follow the workspace's default inference geo. The reverse case works the same way: an override that carried a geo but no `effort` would ignore the agent's stored effort and run at the model's default level.

The geo you send in the override is applied to the session. It is validated against the workspace's `allowed_inference_geos` when the session is created, so check that your value is on that list before the job starts.